Teams on AWS, Google Cloud or Microsoft Foundry all had a route to the Fable model released on November 9, 2026. On AWS the options were Amazon Bedrock (`bedrock-runtime`) and Claude Platform on AWS. For Google Cloud, both the Anthropic managed and the Google managed versions of Claude Models on Google Cloud carried it. Microsoft users had Claude in Microsoft Foundry, and the Claude API offered it as well. The model in question was Claude Fable 5.2, whose ID is `claude-fable-5-2`.